After creating a company-wide Claude Code cloud environment, Arjun, an Owner on a Team plan, expected it to be preselected for new hires. It isn't, and he can't see why.

Creating or sharing an environment doesn't make it the organization's default. Owners choose the default environment separately, at claude.ai/admin-settings/claude-code. Creating and editing shared environments happens on a different page, **Cloud environments** in admin settings.

Arjun opens claude.ai/admin-settings/claude-code and selects his shared environment in the **Default environment** list. In the Desktop app, the mobile app and at claude.ai/code, that organization default fills the selection for members who haven't picked an environment themselves. Threads in a project are an exception, because they use the environment set in the project's settings.